**Q: I had a bookmark to a dated snapshot right under `specification/` in the MCP `ext-tasks` repo, and I'm confused about where those folders are supposed to live now. Any idea?**

Look under the stage directory and then the extension's name. SEP-3392, the Model Context Protocol's Extension Lifecycle proposal created 2026-09-25, relocated the dated snapshots and `draft/` directories that sat directly under `specification/`, as they did in `ext-apps` and `ext-tasks`. They belong under the extension's own directory. `ext-tasks` was classified as Beta, so a snapshot path looks like this:

```
specification/beta/tasks/2026-07-28/
```

GitHub does not redirect a moved path, so a bookmark to the old location on the default branch breaks. A link that points at a tag or commit keeps working.